**Block nonessential services** is a setting on the Claude for Government **Config** page, added in release 2026.11.24.1 and off by default. When an administrator turns it on, Claude Desktop goes without optional features such as connector widgets, connector and website icons, and some file previews.